**Q: I'm new to this and have never managed to set up a pivot table. Can Claude make one and a chart if I just describe what I want?**

Describing it is enough. Claude for Excel builds pivot tables and charts from your data based on a plain-language request, and it tells you what stands out. For a headcount workbook, you could ask:

```
Create a pivot table showing headcount by department and level, then add a stacked bar chart to visualize it.
```

In Claude Academy's HR headcount planning tutorial, that request produced the pivot table and the stacked bar chart, plus insights such as which job level has the most people and where they are concentrated. Claude for Excel is available on all paid plans and appears as a sidebar.